Sign in with Claude's warning for waiting apps covers any app that starts a sign-in and waits for the result, including desktop, mobile and CLI apps. Such an app has to complete the sign-in on the device it runs on. Ignoring this opens a hole: a different person can be signed in as your user. The feature is a Claude Platform beta.